**I just tried to jump to another client's matter in the claude-for-legal corporate-legal plugin. What actually happens under the hood, and what if I mistype the name?**

The command is `/corporate-legal:matter-workspace switch <slug>`, where the slug is the matter's folder name. Claude is told to check first that `matters/<slug>/matter.md` exists. If no such file is found, which covers a mistyped name, it offers `/corporate-legal:matter-workspace new <slug>` so you can create the matter. When the file is there, Claude edits one line in the practice-level CLAUDE.md, the plugin's practice profile:

```
Active matter: <slug>
```

It then displays the summary from that matter's `matter.md`, which lets you verify you landed on the right engagement.